A freelancer writes his video page as a `<script type="module">` and uses the CDN build of Zoom's custom video library. Sometimes his code runs before the library is ready.

The `build-zoom-video-sdk-app` skill in the Zoom plugin (Anthropic's knowledge-work-plugins repository) calls this a race condition: the Zoom Video SDK may not be loaded yet. Its fix is a `waitForSDK()` helper that checks every 100 ms until `WebVideoSDK` is defined, and rejects with "SDK failed to load" after a default timeout of 10,000 ms.

```javascript
function waitForSDK(timeout = 10000) {
  return new Promise((resolve, reject) => {
    if (typeof WebVideoSDK !== 'undefined') {
      resolve();
      return;
    }
    const start = Date.now();
    const check = setInterval(() => {
      if (typeof WebVideoSDK !== 'undefined') {
        clearInterval(check);
        resolve();
      } else if (Date.now() - start > timeout) {
        clearInterval(check);
        reject(new Error('SDK failed to load'));
      }
    }, 100);
  });
}

await waitForSDK();
const ZoomVideo = WebVideoSDK.default;
const client = ZoomVideo.createClient();
```